**Scope creep: warning signs compared with preventive measures**

Scope creep is the growth of a project beyond what its spec set out. The write-spec skill in Anthropic's product-management plugin (GitHub repository anthropics/knowledge-work-plugins) handles it with two separate lists, one for recognizing the problem and one for preventing it.

**Recognition.** The skill says that scope creep happens when:

1. Requirements keep getting added after the spec is approved.
2. "Small" additions accumulate into a significantly larger project.
3. The team is building features that no user asked for ("while we're at it...").
4. The launch date keeps moving without explicit re-scoping.
5. Stakeholders add requirements without removing anything.

**Prevention.** The measures differ from the signs in that they are things the spec's author and team do deliberately. Three of them are compared here.

| Measure | What the write-spec skill recommends |
|---|---|
| Boundaries in the document | Write explicit non-goals in every spec, and separate "v1" from "v2" clearly. |
| A price for additions | Require that any scope addition comes with a scope removal or a timeline extension. |
| A limit on investigation | Time-box it, as in "If we cannot figure out X in 2 days, we cut it". |

Non-goals are the things that a spec declares out of scope. The skill treats them as being as important as goals, and its stated reason is that they prevent scope creep during implementation. The rule on additions speaks most directly to the fifth sign, since a stakeholder who adds a requirement must also remove something or accept a longer timeline.